**`Client` in the TypeScript MCP SDK**

`Client`, exported by `@modelcontextprotocol/client` in TypeScript MCP SDK 2.0.0 or higher, is the one object a program uses to talk to a Model Context Protocol (MCP) server. Listing the server's tools is a method on it, and calling one of those tools is another method on the same object. The TypeScript client tutorial stores the instance as `this.mcp`, so fetching the tool list reads:

```typescript
const toolsResult = await this.mcp.listTools();
```